# How to set up the ClinicalTrials.gov connector in Claude and Claude Code

The ClinicalTrials.gov connector is a remote connector that links Claude to ClinicalTrials.gov API v2, the interface to the NIH/NLM registry of over 500,000 clinical trials from 221 countries and territories. It lets Claude search those trials, analyze their endpoints and support research operations. The setup steps depend on your role and on where you work.

## You are an organization Owner on a Team or Enterprise plan

1. Open Admin settings > Connectors.
2. Click "Browse connectors".
3. Click "ClinicalTrials.gov".
4. Click "Add to your team".

## You are an individual Claude user

1. Open Settings > Connectors.
2. Find "ClinicalTrials.gov".
3. Click "Connect".

The two paths end on different buttons. An Owner finishes with "Add to your team" under Admin settings, and an individual finishes with "Connect" under Settings.

## You want the connector in Claude Code

Claude Code uses the connection that you made in Claude, so complete the setup in Claude first. Then continue in Claude Code:

1. Sign in with the same Claude account. If you need to switch accounts, run:

```
/login
```

2. Restart Claude Code.
3. Confirm the result by running:

```
/mcp
```

Look for the connector in the claude.ai section of the list that `/mcp` shows. When ClinicalTrials.gov is absent from that section, select Show unused connectors at the end of it.